**What a redacted thinking block contains**

A redacted thinking block, which the Claude API can return with extended thinking when internal safety systems flag Claude's reasoning, is not empty. It holds the actual thinking in encrypted form. A developer can't read it as ordinary reasoning text, but can pass the complete message back to Claude in future conversations, and no context is lost by doing so.